What happens when a backend adds a parameter to an endpoint while an agent's Claude API conversation is still running? The tool's schema is now stale, and the fix is to send the tool again in full, with its name unchanged and its `input_schema` or description updated. From that message on, the new version is the one in effect. One limit applies: the name cannot move to a different type of tool, and an attempt to do so fails with a 400. The mechanism is a `tool_addition` block in an appended `role: "system"` message, available with the `inline-tools-2026-09-15` beta header.